Between each step of a browsing session, a veterinary clinic's supply-reordering tool has to write progress to its own database, so its developer wants to own the back-and-forth with Claude instead of handing it off.

The browser toolset, in beta in Anthropic's Python and TypeScript SDKs, allows that, because the tool runner that can run the agentic loop is optional. Your code then has three jobs. It sends the driver (your subclass of `BetaAbstractBrowserToolset20260801`) in `tools`, reads the member calls out of Claude's response, and gets each answer from the driver's `tool_result` method, spelled `toolResult` in TypeScript.

```python
response = client.beta.messages.create(
    model="claude-opus-5-6",
    max_tokens=1024,
    tools=[browser],
    messages=messages,
)
# for each of the driver's tool_use blocks:
result = browser.tool_result(call)
```

One duty comes with the control: the browser use tool requires stopping at the first failed call, and your loop must enforce it.